`x-should-retry: false` has a narrow meaning for the stored-upload checks in the Claude Platform Plugins API: do not repeat the request without a check. Both checks still apply when the header is present. After Create a plugin, you still send the create again, since the response is the check. After Create a version, you still compare the plugin's versions with the `latest_version_id` that you recorded and resend only if no newer version is yours.